Glen owns a hardware store and can't recall what he called any of his reports. He types "the Monday numbers" and hopes that is enough.

Owners rarely use a report's exact name, so the report-builder skill in Anthropic's small-business plugin has Claude match a request to a saved report by intent. Its `saved_reports.md` file gives four mappings, where cadence means how often or when a report runs. "the Monday numbers" points to the report whose cadence is Monday, which answers Glen. "run the weekly one" points to the only report with weekly cadence, and Claude asks which is meant if there are several. "same as last time" means the most recently run report. "my sales report" means the report whose primary metric is sales.